Leaving a repository out of a list you send has a different effect from leaving out the whole list. In the first case the Claude Tag Bundle loses that repository, including one that someone added in claude.ai between your read and your write. In the second case the list is kept unchanged. Both outcomes follow from how the Claude Tag API's repositories update works: it replaces each list it receives. The API is in beta, for Claude Enterprise organizations only.